“Admin access needed” and “You have view-only access here” are the two permission messages in Claude Platform's Verification Portal, and their remedies differ. For the first, confirm that you're in the organization that you want to link from. Then click **Try again** if your role can link accounts, or hand the task to someone whose role can. For the second, ask an admin of all the organizations linked to yours in the portal to link the account, or contact Anthropic support.